Get Chat Project Usage is a beta organization analytics endpoint of the Claude API. It is called with `GET https://api.anthropic.com/v1/organizations/analytics/apps/chat/projects` and returns activity metrics for each chat project in the organization, sorted by project ID and split into pages with a cursor. Two conditions apply to every call: the organization must be on a Claude Enterprise plan, and the API key must have the `read:analytics` scope. Data is typically available with a 1-day lag and may be revised by a few percent over the following days.